**A colleague told me the Claude Code Base Action only works with an Anthropic API key. True?**

That's mistaken. An API key is one option, and a Claude Code OAuth token can be used instead. With an API key, the step's `with:` block includes:

```yaml
anthropic_api_key: ${{ secrets.ANTHROPIC_API_KEY }}
```

To authenticate with an OAuth token, set the `claude_code_oauth_token` input in its place:

```yaml
- name: Run Claude Code with OAuth token
  uses: anthropics/claude-code-base-action@beta
  with:
    prompt: "Update dependencies"
    claude_args: '--allowedTools "Bash(git:*),Read,Glob,Grep"'
    claude_code_oauth_token: ${{ secrets.CLAUDE_CODE_OAUTH_TOKEN }}
```

In the Base Action README's examples, both credentials are read from secrets, named `ANTHROPIC_API_KEY` and `CLAUDE_CODE_OAUTH_TOKEN` respectively.